A new teammate is writing a cheat sheet for Claude Code and stalls on one line. He wants conversations compacted at two hundred thousand tokens and can't tell whether he must type all the zeros.

For the `/autocompact` command and the `--autocompact` flag, which set how full the context window gets before Claude Code compacts, he has three ways to write a size:

- a plain token count, such as `200000`
- a number with a `k` or `M` suffix, such as `500k` or `1M`
- a bare number between 100 and 1000, read as thousands, so `200` gives 200,000

These lines therefore request the same window:

```text
/autocompact 200000
/autocompact 200k
/autocompact 200
```

The size has to be 100K tokens or more. The bare-number shorthand doesn't carry over to the `CLAUDE_CODE_AUTO_COMPACT_WINDOW` environment variable, where `200` means 200 tokens.